Elena keeps the books for two restaurants that use the same linen service, each with its own account. She wants Claude to remember both. She has also noticed that an entry she stored with a typo disappeared, and that one vendor's site never offered to remember anything.

All three observations match the limits of Claude's saved logins, a beta feature rolling out gradually on Pro, Max, and Ultra plans in the US. Each site can have only one saved login, so Elena has to pick which restaurant's account to store. When a site refuses the password, Claude may delete the login that was saved a moment earlier, which explains the missing entry. Not every website is supported either. Where Claude is unable to store a login, the save option simply isn't shown.